**client.files.delete() in the Anthropic Python SDK**

`client.files.delete(file_id)` removes a file from the Files API, the part of the Claude API that stores uploaded files. Its argument is the file ID that was returned when the file was uploaded.

```python
client.files.delete(file_id)
```

Until this call is made, an uploaded file stays in storage. Deletion is permanent: a deleted file can't be recovered. Any request that still names the deleted file's ID fails with a 404 error, so move requests to another file ID before deleting.